**We run Slack Enterprise Grid and share some channels across workspaces. One Claude Tag setting shows a source of `slack_grid_channel`. What is that pointing at?**

It points at the same channel, as it is set up under another workspace of your Enterprise Grid. In the beta Claude Tag API, `sources` on a Slack channel object names where each setting's value comes from, and `type: "slack_grid_channel"` (`BetaClaudeTagSlackGridChannelSettingSource`) says the value comes from that other setup of the channel you addressed.

The source has a `slack` field with Slack's own identifiers, `channel_id` and `workspace_id`, for the channel under that other workspace. A channel shared across the Grid keeps one Slack channel identifier in every workspace that sees it, so `workspace_id` is the part that tells you which workspace's setup supplied the value.